**A token pasted into a chat channel**

While debugging a warehouse inventory summarizer, an engineer pasted a retailer's access token into a public chat channel. The app uses Linked billing with Claude Platform OAuth, a beta service. The retailer's connection is active, and it never approved the `offline_access` scope, so the connection has no refresh token.

For such a connection, the normal way to get a new access token involves no unlinking: send the customer to approve again with the same `scope`, which gives the app a new access token.

A leak is the exception. Approving again doesn't revoke the earlier access token, so the approval would leave the pasted token unrevoked. The engineer must unlink the retailer first, which makes the connection's OAuth tokens stop working, and then send the retailer to approve again. New requests that bill the retailer stop until the app exchanges the new approval's code.